Claude Design builds prototypes from what Claude knows, and Claude may be missing some facts about a product, such as its real pricing. When a detail is missing, Claude may ask the user for it, or it may make an assumption and continue. Users should always review Claude's work and check the details before they share the design with anyone.